# Design note: what a lab server needs from its admins for Claude Science

Claude Science (beta) can run code on your own compute: a server, lab machine, or cluster connected by running the **Add compute** command on it. Some obstacles need an admin, and this note sorts them by who acts.

## Firewall rules

A machine behind a firewall needs outbound HTTPS to four hosts:

```text
api.anthropic.com
platform.claude.com
claude.ai
downloads.claude.ai
```

Installing packages requires six further entries:

```text
pypi.org
files.pythonhosted.org
conda.anaconda.org
cran.r-project.org
github.com
*.githubusercontent.com
```

Where the firewall can't permit these sites, the fallback is to connect over SSH.

## Sandbox installation

Claude's code is sandboxed by bubblewrap. If connecting the machine needs `sudo` and the researcher lacks it, the terminal displays a line that installs bubblewrap. The machine's admin runs that line, and the researcher then repeats the **Add compute** command.

## An error for a different admin

When R on the connected machine fails with `SSL connect error`, the cause may lie with the remote site, whose encryption may be outdated. The admin of that site is the person who needs to update it. An interim workaround needs only a request to Claude: download the file with the R package `curl`, setting both `ssl_cipher_list` and `ssl_ec_curves` to `"DEFAULT"`.